**Hook configuration shape in plugin-dev's "Common Hook Patterns"**

The hook configuration used throughout "Common Hook Patterns", a reference in Anthropic's plugin-dev plugin for Claude Code, is a JSON object whose keys are event names such as PreToolUse, PostToolUse, Stop, SessionStart or Notification. Each event maps to an array of entries. An entry has a "matcher" and a "hooks" array. Every hook in that array is either `"type": "prompt"` with a "prompt" string or `"type": "command"` with a "command" string.

```json
{"PreToolUse": [{"matcher": "Write|Edit", "hooks": [{"type": "prompt", "prompt": "..."}]}]}
```